Bypass permissions mode in a Claude Desktop Code session does not guarantee that every approval prompt disappears. One exception involves two settings: `blockReadsOutsideWorkingDirectories`, which restricts reads outside the session's working directories, and Claude Code's `sandbox.autoAllowBashIfSandboxed`, which lets most sandboxed shell commands run without asking when it is `true`. With the first on and the second off, a sandboxed command that reads outside the working directories can still prompt the user.